**If I ask Claude for a WhatsApp campaign in Supersei, it goes out straight away, correct?**

No, it does not go out at once. With the Supersei CRM connector, a WhatsApp or email campaign is first prepared as a draft. Marketing users can preview the audience, and the campaign is launched only after they confirm the exact count. The marketplace listing puts it this way: "Marketing can preview an audience, prepare a WhatsApp or email campaign as a draft and launch it only after confirming the exact count." The confirmation step applies to both campaign types, WhatsApp and email.